Compacting a conversation, or clearing old tool results from it, is beta functionality of the Claude API, and the Anthropic Go SDK exposes it through `client.Beta.Messages.New`. The wanted operations are listed as `anthropic.BetaContextManagementConfigEditUnionParam` values in a slice named `Edits`. That slice sits inside an `anthropic.BetaContextManagementConfigParam`, which is assigned to the `ContextManagement` field of `anthropic.BetaMessageNewParams`. This fragment lists a compaction edit, which needs the `compact-2026-01-12` beta:

```go
ContextManagement: anthropic.BetaContextManagementConfigParam{
    Edits: []anthropic.BetaContextManagementConfigEditUnionParam{
        {OfCompact20260112: &anthropic.BetaCompact20260112EditParam{}},
    },
},
```